If Claude Tag will work with Spanner, Bigtable, Firestore, or Pub/Sub through a Google Cloud connection, the custom instructions should direct Claude to each client library's REST transport. The reason is that the connection refuses gRPC calls as long as its credential-minting block is on. That block is the **Block requests that mint new credentials** checkbox in the **Connect a Google Cloud identity** dialog, which comes selected unless the admin clears it.